**Continuing an earlier conversation stored in Postgres**

Picking up a previous session whose transcript sits in Postgres takes two values in the Claude Agent SDK for Python: the store that holds the transcript and the earlier session's ID. Both go into `ClaudeAgentOptions` for a `query()` call, as `session_store` and `resume`. Below, `store` is a `PostgresSessionStore`, the SDK's reference Postgres adapter that you copy into your project, built on an `asyncpg` pool named `pool`.

```python
store = PostgresSessionStore(pool=pool)

async for message in query(
    prompt="Continue where we left off",
    options=ClaudeAgentOptions(session_store=store, resume="previous-session-id"),
):
    ...
```